Three checks let a Cloud Functions workload through Workload Identity Federation (WIF) to the Claude API while turning away other Google identity tokens. The token must be addressed to `https://api.anthropic.com`, must carry the exact subject `104892101234567890123`, and must name the expected service account email. The subject is compared in full rather than through `subject_prefix`, which is never used for Google tokens. In the Anthropic federation rule, these checks are written as the `match` block:

```json
"match": {
  "audience": "https://api.anthropic.com",
  "claims": {
    "sub": "104892101234567890123",
    "email": "inference-worker@my-project.iam.gserviceaccount.com"
  }
}
```